Hannah is a student working through the Building with the Claude API course. She has just implemented `list_prompts` and `get_prompt` in the course's example Model Context Protocol (MCP) client, and she wants to see her work run without writing a separate test script.

The example client's command-line interface lets her try MCP prompts, which are sets of user and assistant messages defined on an MCP server. She starts it in a terminal:

```
uv run main.py
```

Typing a forward slash makes the available prompts appear as commands. Selecting one may ask her to choose from available options, such as document IDs. To run the "format" prompt on a document, she enters:

```
/format plan.md
```

The complete prompt is then sent to Claude. The "format" prompt rewrites the contents of a document in Markdown format, so this command applies that task to `plan.md`.